**The portable JSON string encoding in Claude Desktop on 3P**

The JSON string is the portable encoding for array- and object-typed keys in Claude Desktop on third-party (3P), and it works on every platform. In a `.mobileconfig` it is one `<string>` element containing `[...]` or `{...}`:

```xml
<string>["claude-sonnet-5","claude-opus-5"]</string>
```

On Windows the same JSON text goes in a `REG_SZ` value. A macOS profile has one alternative: a native `<array>` or `<dict>`, which the app reads as the equivalent JSON.